**Reference: the life of one tool call under async tools**

In Claude Managed Agents (beta header `managed-agents-2026-04-01`), a session created with async tools lets the agent continue while calls are open. The client follows each call separately on the session's event stream. The stages below describe what the client owes a single call.

| Stage | What the client sees | What the client does |
| --- | --- | --- |
| Allowed custom call | `agent.custom_tool_use`, and the call is allowed | Starts the tool, continues reading the stream, and sends `user.custom_tool_result` on completion |
| Call needing a decision | `agent.tool_use`, `agent.mcp_tool_use` or `agent.custom_tool_use` with `evaluated_permission` equal to `ask` | Reviews it, continues reading the stream, and sends `user.tool_confirmation` with the decision |
| Failed delivery | A network error, a 429 or a 5xx status when sending a result | Sends the result again |
| Closed by the server | The server's error result for the call | Treats its own result as ignored |

The permission field is `evaluatedPermission` in Java and PHP and `EvaluatedPermission` in C# and Go.

**Ordering.** Answers are accepted while the session is `running`, in whatever order they become ready. One sequence is enforced: a custom tool call that needs confirmation must get its `user.tool_confirmation` before its `user.custom_tool_result`, and reversing them produces a 400 error.

**Resending.** A call waits until it has a result, and a second result has no effect on it, which makes a retry safe.

**Closing.** The server can close a call while client code is executing it, for example at an interrupt. That code keeps running, so the client has to watch for the error result. A self-hosted worker can also still run the closed call.